Rovo Chat is Atlassian's in-app assistant. It helps customers move work forward inside Jira, Confluence and the rest of the Atlassian suite, and it serves millions of users. Anthropic's Atlassian case study describes Claude as a base agent model for Rovo Chat, one of the models the assistant uses. Rovo Chat chooses the right tools and skills from among the thousands that Atlassian has exposed.